# Design review: prompt fix or tool for date arithmetic in a Claude API app

**Proposal under review.** A developer's reminder assistant, built on the Claude API, sometimes picks the wrong date when a user asks for a reminder far ahead. The developer proposes two changes: add prompt instructions telling Claude to count days carefully, and later ship all of the assistant's planned tools in a single change.

**Comment 1: replace the prompt instructions with a tool.** The wrong dates match a limitation that Claude Academy's "Building with the Claude API" course describes for Claude generally, without naming a model version. Claude doesn't always handle time-based addition well, particularly when it looks many days into the future. The course's reminder project answers this with a custom tool, a capability built by the developer for Claude to call, named "add duration to date time." The tool gives Claude a reliable way to do the addition.

**Comment 2: apply the same rule to other gaps.** The course states the principle broadly. Where the model has limitations, extend what it can do through tools, and avoid trying to work around those limitations in prompts. Tools bridge the distance between Claude's natural abilities and what the application needs.

**Comment 3: split up the tool work.** The course implements its tools one at a time and begins with the simplest. That order lets a developer understand how tool calling works before taking on more complex functionality, which a single large change would not allow for.

**Decision.** Drop the prompt workaround, add the duration tool to the plan, and deliver the planned tools individually, simplest first.